# Recipe: keep a snapshot of plugin IDs and compare it on each run

**Use when:** you need to know which plugins have entered your Claude Enterprise organization's inventory since you last looked. The Plugins API serves Claude Enterprise organizations only, excluding those with HIPAA readiness enabled, and needs an Enterprise Admin API key.

**Method:** list every plugin in scope, store the `id` values, and subtract the stored set next time. This Python SDK script tracks organization-owned plugins:

```python
import json
from pathlib import Path

import anthropic

client = anthropic.Anthropic()
snapshot = Path("plugin_ids.json")
known = set(json.loads(snapshot.read_text())) if snapshot.exists() else set()

plugins = client.organization.plugins.list(owner_type="organization", limit=20)

current = set()
for plugin in plugins:
    current.add(plugin.id)
    if plugin.id not in known:
        print(f"{plugin.id}: {plugin.name}")

snapshot.write_text(json.dumps(sorted(current)))
```

The `for` loop requests further pages when it needs them, so `current` ends up complete even though `limit` is 20.

**Why IDs and not dates:** the call behind this code, `GET /v1/organizations/plugins`, accepts four RFC 3339 bounds: `created_at[gte]`, `created_at[gt]`, `created_at[lte]` and `created_at[lt]`. Passing the previous run's time as `created_at[gt]` looks cheaper, but a plugin might join the list with a `created_at` older than that run, and the filter would hide it.

**Variations:** without filters, the endpoint returns plugins from the organization's marketplaces and from members' personal marketplaces together, newest `created_at` first. `owner_type` takes `organization` or `user`. `marketplace_id` and `owner_user_id` narrow the result further. Each filter you add is joined to the others with AND, so a plugin must satisfy all of them to appear.